When a chat or token-count request to Claude for Government exceeds the size allowed for one request, the suggested remedies are a new conversation, fewer attachments, or smaller attachments. That advice appears in a "Request too large" message. Release 2026.10.14.1 changed the error for this case, which since then has been a 413 named `request_too_large`.